**Q: I exported `CLAUDE_CODE_PROJECT_DIR_NAME=work` and nothing changed. Claude Code still uses the long path-based folder in `~/.claude`. Bug?**

That is intended behavior. Claude Code disregards `CLAUDE_CODE_PROJECT_DIR_NAME` whenever `CLAUDE_CONFIG_DIR` is unset.

The name you choose stays the same no matter which working directory you start in. Under the default `~/.claude`, a fixed name would therefore pool the transcripts and auto memory of all your projects in a single directory. Give Claude Code a config directory as well and the name takes effect:

```bash
CLAUDE_CONFIG_DIR=/srv/tenant-a CLAUDE_CODE_PROJECT_DIR_NAME=work claude
```

Check your version too, because the variable requires Claude Code v2.1.234 or later.